Which Bundles apply in a Slack channel depends partly on whether another workspace shares that channel. A Bundle, in Claude Tag, is a named set of access that can include connectors and repositories. An access review that was accurate before the channel was shared may not hold afterward. This effect of sharing a channel with another workspace is one of the gaps to account for when auditing through the beta Claude Tag API, which serves Claude Enterprise organizations only.